**What Claude gained in Slack**

Four abilities set the newer Slack experience apart from the earlier Claude in Slack: Claude carries context from one day to the next, sets up follow-ups for itself, checks in without being prompted and works under an identity of its own. People who used the older integration find Claude in the same place and can keep working in familiar ways. The successor, which Claude in Slack switched over to on August 3, 2026, is called Claude Tag and is in beta for Team and Enterprise plans.